Five dollars is written as "500" in a Claude Managed Agents budget, because the amount counts cents. When a session with async tools reaches its budget, the API turns away new messages. The developer has two ways forward: set a higher budget or remove the budget. The symptom is a 400 response to a `user.message` event. Managed Agents is in beta.